**Keeping server and client timestamps apart in code**

Server timestamps and client `Date.now()` fallbacks must never be ranked against each other when MCP App widget copies in Claude elect the newest instance over a `BroadcastChannel`. A single guard at the top of the TypeScript comparison function enforces this: a peer whose key has a different origin is not counted as younger. Peers of matching origin continue through `orderKey`, the `seq` counter, and finally the instance ID. The guard in `isYounger` reads a tag of type `KeySource`, whose initial value is `"client"`.

```ts
type KeySource = "server" | "client";
let keySource: KeySource = "client";

// First statement of isYounger(other), before the orderKey, seq and instanceId checks:
if ((other.keySource === "server") !== (keySource === "server")) return false;
```